The roi-attribution skill is one of ten skills in the Common Room plugin, which lives in the partner-built folder of the anthropics/knowledge-work-plugins repository on GitHub. Its job is to connect what sales reps do in Common Room to Salesforce outcomes: opportunities, pipeline and closed won. It begins by agreeing the customer's definitions of stages, opportunity types, amount, match rule and timing. Only then does it count outcomes and, where the data allows, attribute them to rep actions. It can also save the attributed accounts as a Common Room segment.